**Questions about reading a computer use test run**

Computer use is the feature that lets Claude operate a desktop environment. These questions come up when examining a quality assurance (QA) run that Claude performed with it.

**The log shows `"key"` and `"Return"`. What happened there?**
Claude pressed Enter. To press a key, Claude calls the computer tool with action `"key"` and passes the key's name as text, so action `"key"` with text `"Return"` is the Enter keypress. In the Claude Academy QA example of a React @-mention autocomplete component, that call turned "@document.pdf" into a mention in the text area.

**How can Claude notice that something is in the wrong place?**
Screenshots show Claude what is on screen. Together with clicking, typing and navigating between applications and tabs, they let Claude follow multi-step processes that require visual feedback.

**Is there a case where this found a layout bug?**
The React autocomplete example is one. Claude ran three tests and passed the first two. It failed the third, reporting that the autocomplete dropdown showed up at the top of the page after a backspace press.

**Why not run such checks by hand?**
Claude can spot problems that manual testing might miss. It can also rerun an identical set of tests consistently after every code change.

**Is Claude's report the final word?**
No. Review the findings and manually verify the results that matter. For the dropdown failure, that would mean adding a mention yourself, pressing backspace and looking at where the list appears.